# Troubleshooting: Token Limits That Do Not Match Expectations on the Claude API

**Symptom: a 700k-word archive fit on Claude Opus 4.6 but is too large for Claude Opus 5.6.**

The window did not shrink, but the tokenizer changed. Models that predate the current tokenizer fit about 750k words in 1M tokens. The current tokenizer, introduced with Claude Opus 4.7, fits roughly 555k words, or 2.5M Unicode characters, in the same 1M tokens. Claude Fable 5.2, Claude Opus 5.6, Claude Sonnet 5.6 and Claude Haiku 5.5 each have a 1M-token context window, so moving among them does not raise the limit. Plan inputs around the 555k-word figure.

**Symptom: a job needs 200k tokens of output from one request.**

The synchronous Messages API caps output at 128K tokens on Claude Fable 5.2, Claude Opus 5.6, Claude Sonnet 5.6 and Claude Haiku 5.5. A higher limit of up to 300k output tokens is available in beta on the Message Batches API with this beta header:

```
output-300k-2026-03-24
```

The supported models are Claude Opus 5.5, Claude Opus 5, Claude Opus 4.8, Claude Opus 4.7, Claude Opus 4.6, Claude Sonnet 5.5, Claude Sonnet 5, Claude Sonnet 4.6 and Claude Haiku 5.5. Check three things: the request goes through the Message Batches API, it carries the header, and its model is in that list. Claude Haiku 5.5 is the only one of the four latest models that appears there.

**Side effect on cost.** Batch API requests are 50% off base prices. The base price of Claude Haiku 5.5 starts from $0.10 per million input tokens and from $0.50 per million output tokens.